**Designing the next launch the same way as the last**

When another launch comes up and you want Claude to handle it like the previous one, two inputs are needed: the name of the launch and the saved process. Give both in a new chat inside your brand project, where chats use your brand files and instructions. The saved process is a skill, meaning steps written down for Claude, and you call it with a slash plus its name. If you named it launch-design-process, type `/launch-design-process`.